**Q: Zoom plugin for Claude: which skill picks between the SDKs and APIs?**

That is plan-zoom-product, a skill in the partner-built Zoom plugin in the anthropics/knowledge-work-plugins GitHub repository. It chooses the right Zoom building surface for a use case and explains the tradeoffs. A surface is the Zoom product or interface that an integration is built on, and the skill decides among nine of them:

- Zoom REST API
- Webhooks
- WebSockets
- Meeting SDK
- Video SDK
- Zoom Apps SDK
- Phone
- Contact Center
- MCP

The skill's description says to use it when deciding between these options for a specific product idea or integration goal.